Zoom Canvas's listing on the Claude marketplace says Claude can manage data tables, and three of its tools work at the level of the table rather than on columns or rows:

```
canvas_data_table_create_data_table
canvas_data_table_list_data_tables
canvas_data_table_update_metadata
```

Going by their names, these cover creating a data table, listing data tables and updating metadata. Each begins with the prefix `canvas_data_table_`.